Sam tests how a Claude Code planning plugin handles the fifth message of a saved conversation. After `claude plugin eval .`, that case has no comparison score, and the terminal shows `single-arm (no Δ)` with the case's name.

This is the default in `claude plugin eval` (Claude Code v2.1.269 or later). The case resumes a transcript through `context.history_file`, and the target is a path (`.`) rather than an installed plugin's name. Under those two conditions only the with-arm runs, meaning the runs with the plugin loaded, on the assumption that the recorded conversation already reflects the plugin. The notice on stderr names the affected cases.

To compare the resumed turn with and without the plugin and get `Δ`, the difference between the two scores, Sam passes the ablation flag:

```bash
claude plugin eval . --ablation with-without
```